`report.md` is the written account that a Binder Gauntlet run (binder-gauntlet skill, anthropics/life-sciences repository) leaves in the working folder. It gives the chosen binding site and the reasoning behind it, the tools and settings used, and the number of candidates generated, screened and kept at each stage. It also records where the gauntlet's checks changed a decision, how the final panel of miniprotein binder designs was selected, the numbers and what they measure, and a list of items to verify by hand.